# Worked Example: Budgeting Words for an Initiating-Coverage Report

This example applies the length rules of Task 5 (Report Assembly), the final step of the `initiating-coverage` skill in Anthropic's `financial-services` repository, to a hypothetical report. The ranges come from the skill, and the specific choices are illustrative.

**Pick a total.** The skill specifies a `.docx` equity research report of 10,000-15,000 words, with 10,000 as the minimum. Suppose the plan is 14,000 words.

**Place the company research.** Task 1 of the skill produces a 6,000-8,000 word research document, which Task 5 calls the "Company 101" content. All of it is to be copied in verbatim, and it should make up 40-50% of the report. A 6,000-word Task 1 document would be about 43% of 14,000 words, inside that band.

**Allot Projection Assumptions.** The skill asks for 2,000-3,000 words here, detailed product by product and region by region. Assign 2,500.

**Allot Scenario Analysis.** The range is 1,500-2,000 words, with specific parameters for the Bull, Base and Bear cases. Assign 1,800.

**Count what remains.** Those three blocks total 10,300 words, which leaves 3,700 for the rest of the report.

**Check the layout targets.** Word count is only one of the specifications. The document must also reach 30-50 pages, never fewer than 30, and carry 25-35 embedded chart images and 12-20 comprehensive tables. The skill wants text-dense pages, with charts every 200-300 words and text plus visuals filling 60-80% of each page.